**I'm a consultant who builds market and competitor sections every week. What can Claude do for that in PowerPoint?**

Claude for PowerPoint can produce the sections and summaries that go into consulting deliverables. Prompts along these lines fit the job:

* "Build a market sizing section with TAM, SAM, SOM slides."
* "Create a competitive landscape slide comparing 4 players."
* "Summarize these survey results."

Load the client or corporate template before you ask, so that Claude generates the slides in its layouts, fonts, and colors. One limit applies directly to your work: the add-in is not recommended for final client deliverables without human review, so someone needs to go through the slides before the client sees them.